**Q: Code review question. A colleague's config for the Claude API describes `adaptive` as "an effort setting somewhere below `high`." Correct?**

No, that comment mixes two categories. `adaptive` is a thinking type, while `high` is an effort level, so the two don't sit on the same scale.

Thinking is the work Claude does before it answers. Under adaptive thinking, Claude determines for each request whether to think at all. Effort is a separate control that sets how many tokens Claude spends on the whole response, including how often and how deeply it thinks. Ask your colleague to label `adaptive` as the thinking type and to leave it out of any list of effort levels.